**Q: I expected the stream to stop with `tool_use` so I could run Claude's web search myself and send a second request. It ended with `end_turn` instead. Did something break?**

Nothing broke. That matches Anthropic's example of Messages API streaming with the web search tool (`web_search_20250305`) on `claude-opus-5-6`. One stream carries all three parts: the search call as a `server_tool_use` block, the results as a `web_search_tool_result` block, and then Claude's written answer. No second request appears between them.

The stream closes with a `message_delta` event whose delta is `{"stop_reason":"end_turn","stop_sequence":null}`, and `message_stop` comes after it. A `tool_use` stop reason appears in a different example, where `claude-opus-5` calls a developer-defined `get_weather` tool and the stream ends right after that call.